Who claims the work item decides whether your code forwards a secret in a self-hosted Claude Managed Agents deployment (beta). If the worker polls with `run()` in Python or TypeScript, or `Run()` in Go, the per-session secret is already in its hands. A webhook handler claims items on its own, so it must pass the secret along for `handle_item()` (`handleItem()`, `HandleItem()`) to mount memory stores. Python writes this as `work_secret=work.secret`. The same argument is `workSecret` in TypeScript and `WorkSecret` in Go.